Out of habit, Lena holds the left arrow while editing, and sometimes she taps it after the prompt is already empty. Claude Code then backgrounds her session and opens agent view, interrupting her game scripting work.

She can disable that shortcut with the global config key `leftArrowOpensAgents`, a Boolean that defaults to `true`. It goes in `~/.claude.json`, because Claude Code ignores it in `settings.json`:

```json
{
  "leftArrowOpensAgents": false
}
```

With `false`, pressing `←` on an empty prompt in a session she started in the terminal no longer backgrounds it or opens agent view. One exception remains: in a session she attached to from agent view, `←` on an empty prompt still detaches. The same option appears in `/config` as **← opens agents** when agent view is available.